**The `--accept-command` flag for Claude Code plugins**

`--accept-command <sha256>` is a flag that Claude Code 2.1.271 added to two commands, `claude plugin install` and `claude plugin update`. It accepts exactly the command that an earlier run with `--json` displayed. The flag takes a `<sha256>` value as its argument and is used instead of `-y`.

```
--accept-command <sha256>
```